**`patch` on `sandboxes` suspends and resumes**

`patch` on the `sandboxes` resource (API group `agents.x-k8s.io`) is the verb with which Anthropic's `cma-dispatcher` suspends and resumes the sandbox of a CMA session. The dispatcher needs it on both the claim path (`-claim-mode sandbox_claim`) and the direct path (`-claim-mode direct`). The field involved depends on the API version: `spec.operatingMode` (`Suspended` / `Running`) on `v1beta1`, and `spec.replicas` (`0` / `1`) on `v1alpha1`.